The token limit and the banner are examples of Enterprise Admin Console settings that take effect in a running Claude Desktop 3P app with no relaunch. Claude Desktop 20.10192.0 or later extends this to turning Auto mode on or off and to turning on artifacts, Design, or Slides. One exception applies: if another change needs a relaunch, a feature that the administrator turns on waits for that relaunch. The console is where Anthropic hosts the organization's configuration.